**Once an owner sets organization instructions, do my own Claude instructions stop working?**

They keep working. On Claude Team and Enterprise plans, organization instructions are set by Owners and Primary Owners for everyone in chat, Claude Cowork, and Claude Code, while individual user instructions are the ones you set for your own conversations. Your individual instructions still apply to anything the organization instructions don't address.

Suppose the organization instructions cover only tone, such as "Respond in formal English," and your own instructions ask for short answers. Since the organization says nothing about length, your preference still applies. The organization level takes precedence where the two directly contradict each other, for example if you asked for a casual tone.